A user chatting with a backend Claude Managed Agent through MCP should be able to tell a slow turn from one that stopped. A `status: "timeout"` result from the `wait_for_idle` tool means the agent is still working, so the chat-side Claude is told to say so and offer to go on waiting. When the status is neither `"idle"` nor `"timeout"`, it is told to report that the turn ended early and to name the status. Both rules come from the relay-mode Project instructions that the TypeScript MCP server quickstart in anthropics/claude-quickstarts recommends.